**Finding a past Claude Code session by branch or search**

Locating an earlier Claude Code session became easier on October 24, 2025, when users could narrow the list to the current branch or search through it. Version 2.0.27 delivered these tools together with a new UI for permission prompts. The place where the branch filter and the search were added is the session resume screen.